Two records sit side by side on a reconciliation reviewer's screen, a general ledger entry and the subledger trade it should match, and she wants to know which fields are worth comparing. The diff step of the break-trace skill answers this. The skill belongs to the GL Reconciler plugin in Anthropic's anthropics/financial-services repository.

After both sides have been pulled, Claude lines them up on these attributes:

- posting date
- FX (foreign exchange) rate and date
- account mapping
- quantity sign
- amount sign

The skill's reasoning is that "the differing attribute is usually the cause" of the break. The word is "usually", so a difference points to the probable cause and does not guarantee it. Claude then writes the result up as a one-sentence root-cause statement.